# How to start with Claude Tag in a new Slack channel

Claude Tag is Claude working in Slack, where you address it as `@Claude`. These four steps suit your first session in a channel.

**1. Find out what Claude can reach.**

```text
@Claude what can you access from this channel?
```

Claude's abilities differ from one channel to the next. If you skip this question, Claude may propose work that it can't carry out in this particular channel.

**2. Give it a small task that you can grade.**

```text
@Claude catch me up on this channel since Monday.
```

The words "since Monday" put a boundary on the job, the stakes are low, and you can check the summary yourself because you were present for those conversations.

**3. Ask for a short list of candidate tasks.**

```text
@Claude learn what you can about my role from this workspace, then tell me three tasks you could take off my plate this week.
```

This is a discovery task with a bounded output. Three items take about ten seconds to judge, and you can reuse the list as a menu of things to hand over next.

**4. Save the preferences that should last, then verify them.**

```text
@Claude remember for this channel: keep replies short, and always include a link to the source.
```

Claude usually doesn't keep a preference that you mention in passing, so tell it outright to save the rule. A rule set this way is channel-wide and covers every thread, including your teammates' threads. Claude decides what goes into its memory for the channel, so ask to see what it kept:

```text
@Claude what do you remember about this channel?
```